**Q: My Windows app joins the Zoom Video SDK session fine, but no video shows up. I suspect I have to start the video myself after joining. Is that right?**

Yes. The troubleshooting table in the Zoom plugin's video-sdk/windows skill (a partner-built plugin in `anthropics/knowledge-work-plugins`) gives the cause of "Video not showing" as not calling `startVideo()`. Its fix is to call `videoHelper->startVideo()` in `onSessionJoin`, the session-join callback on your `IZoomVideoSDKDelegate` class. The skill's example obtains the video helper from the SDK object first:

```cpp
void onSessionJoin() override {
    // Start your own video
    IZoomVideoSDKVideoHelper* videoHelper = sdk->getVideoHelper();
    videoHelper->startVideo();
}
```

In the skill's full example, the same callback then goes on to subscribe to self video.